The `stakeholder-summary` skill in the commercial-legal plugin of Anthropic's claude-for-legal repository translates two timing clauses for business readers. For "Auto-renewal with 60-day notice," its wording is: "This renews automatically every year. To cancel, we have to tell them two months before the renewal date." For "Data deletion within 30 days of termination," it offers: "When we cancel, they delete our data within a month. Export anything you need before then." Both rows sit in the skill's table pairing legal findings with business translations.